**MCP prompts are only templates that a user picks from a menu, so I figured security checks were optional there. Am I wrong?**

Yes, validation is mandatory. The Model Context Protocol (MCP) specification version 2026-07-28 states that implementations MUST carefully validate all prompt inputs and outputs. The purpose is to prevent two risks: injection attacks and unauthorized access to resources. Prompts are user-controlled, but that term only describes who decides when a prompt is used, and the server defines the content. Note that the rule covers both directions. Checking inputs, such as the arguments sent with `prompts/get`, is not enough on its own, because prompt outputs need careful validation as well.